The discovery path for skills in a GitHub repository mounted on a Claude Managed Agents (beta) session is `.claude/skills/<skill-name>/SKILL.md`, starting at the repository root and going exactly one directory deep. A file at that path is found when the session starts. These three locations are missed:

```text
.claude/skills/SKILL.md                    (no skill directory around it)
.claude/skills/tools/code-review/SKILL.md  (nested more than one level)
skills/code-review/SKILL.md                (skills directory outside .claude)
```